**Why `"drop_block"` falls short after a text removal**

`"drop_block"` leaves thinking blocks in your stored history, so it isn't enough once a secret, personal data, or injected text has been removed from a Claude API conversation. On models with preserved thinking, such as Claude Opus 5.6, any `thinking` or `redacted_thinking` block can repeat that text, and its contents can't be read or edited. Delete every such block after the first place the text appeared. If the text was in `system` or `tools`, that means all of them. The conversation then continues without that reasoning.